Before pushing a branch, Sofia likes to get a quick review on her own machine. Her team has already written down its review preferences for pull requests, and she has been copying them into her session each time so the local feedback matches.

The copying is unnecessary on a recent version. The local `/code-review` command in Claude Code follows the repository's root `REVIEW.md`, the same file of review-only instructions that the Code Review feature uses on pull requests. This holds in Claude Code v2.1.333 or later, so Sofia confirms that she runs at least that version and then uses `/code-review` with no pasted rules. The guarantee covers the `REVIEW.md` at the repository root. How the command treats `REVIEW.md` files in subdirectories is a separate question that she should check before counting on them locally.